After a late-night reshuffle of her thesis code, Noor, a graduate student in hydrology, started an interactive Claude Code session and saw that her project's instructions had been left out:

```text
Instruction file not loaded (where it leads couldn't be worked out):
path: .claude/rules/shared.md
```

This reason means Claude Code couldn't determine where the memory file leads. One cause is a link that leads back to itself, either directly or by way of other links. When Noor inspected the path, she found that `shared.md` pointed to a second link, which pointed back to `shared.md`.

The first step is the check she made: see whether the file is a link that loops. If it is, she has two repairs to choose from. She can point the link at a file that exists, or she can put a regular file in its place. After either one, she starts a new session.